Research Agent is a multi-agent research system included in Anthropic's `anthropics/claude-agent-sdk-demos` repository. Built on the Claude Agent SDK, it coordinates specialized subagents to research topics and generate reports. It breaks a research request into subtopics, spawns parallel researcher agents that search the web, and synthesizes their findings into a detailed report. The demo also shows detailed tracking of subagent activity. It is for local development only and should not be deployed to production or used at scale.